**Our identity provider syncs groups into our Claude Enterprise org, and some of them are stale. I was hoping to loop over them and delete them with the Claude API. Will that work?**

Not while your directory is connected. An RBAC Group (a role-based access control group) that was provisioned by an identity provider has the source type `"scim"`, and the Claude API cannot delete such a group as long as a directory is connected.

The call you had in mind is the beta Delete RBAC Group endpoint, `DELETE /v1/organizations/rbac_groups/{rbac_group_id}`, available to Claude Enterprise organizations only. Have your cleanup loop skip groups with the `"scim"` source type while the directory connection is in place.